Suppose many Claude requests open with the same content and are going to be processed asynchronously in bulk. The cheapest way to cache that common opening is to split the work into two submissions. One request goes first, alone in its batch, carrying the shared prefix and a cache block with a 1-hour lifetime, and it stores the prefix in the 1-hour cache. You watch that job until it is done, then immediately send the remaining requests. This is the most cost-effective pattern for using the 1-hour prompt cache with the Message Batches API.